Header values such as an observability platform's API key have to be typed in again after one kind of edit to a Claude API OpenTelemetry destination, the endpoint that receives exported spans. The same edit also affects a destination that has a **Traces endpoint URL**, which must be moved to the identical new host or else cleared. The edit that triggers both requirements is a change to the host of the **OTLP endpoint URL**.